The same API key, vaulted twice for Claude Managed Agents with default settings, can work once and fail once. For a service that reads the key from the request body, the credential created through the API gets its secret substituted. The one created in the Console sends the literal placeholder and draws the service's own authentication error. Console-created environment-variable credentials are header-only by default, while the API enables both locations when `injection_location` is omitted. Fix it by ticking body injection in the Console form or by a `POST` of the credential with `{"injection_location": {"body": true}}`.